A retail chain has thousands of staff on Claude, yet the nightly export written by a junior developer lists only people whose email addresses come early in the alphabet. The script makes one request and stops.

The Claude API's List User Activity endpoint (`GET /v1/organizations/analytics/users`) sorts users by email address and uses cursor-based pagination, meaning that results arrive in pages linked by a marker value. The response is an object with two fields: `data`, an array of user activity rows, and `next_page`. The `next_page` value is an opaque cursor for the next page, so the script should treat it as a token and not parse it. It is null when there are no more results.

The developer's export is complete only when a response arrives with `next_page` set to null. The endpoint is for Claude Enterprise organizations and requires an API key with the `read:analytics` scope.